**What `open` and `closed` say about a submitted response**

*Q: Does `status.type` in a Safety Case file track our investigation, or something on Anthropic's end?*

It tracks Anthropic's end. In Enterprise Frontier Safeguards (beta), a Safety Case is Anthropic's request that your team investigate a set of messages, delivered as a JSON file under `review-cases/` in your Case bucket. You can answer it with a response file in `review-responses/`. Finishing the investigation or uploading that file doesn't change the status by itself. `status.type` holds `open` until Anthropic reads a valid response, and Anthropic then rewrites the Safety Case file with `status.type` set to `closed`. Once the file shows `closed`, check `status.reason` too: a `status.reason.type` of `responded` is the confirmation that your response was received.